# How to Get Prose Instead of Markdown

Markdown is the markup behind headings, bullet lists and code blocks in many AI responses. Anthropic's guide "Best practices for prompt engineering for 2026" (November 10, 2025) offers three ways to control response formatting with what it calls modern AI models. The steps below apply them to the goal of receiving paragraphs.

**Step 1: State the wanted format positively.** The guide advises telling the AI what to do instead of what not to do. Replace "Do not use markdown in your response" with "Your response should be composed of smoothly flowing prose paragraphs."

**Step 2: Write the prompt in the style you want back.** A prompt's own formatting may influence the style of the response, according to the guide. If you want minimal markdown in the output, reduce the markdown in the prompt.

**Step 3: Spell out preferences when you need detailed control.** The guide's sample instruction asks for flowing prose in complete paragraphs and says what markdown is reserved for. It also names the two cases in which lists remain acceptable: truly discrete items, or an explicit request from the user.

```
When writing reports or analyses, write in clear, flowing prose using complete paragraphs. Use standard paragraph breaks for organization. Reserve markdown primarily for inline code, code blocks, and simple headings.

DO NOT use ordered lists or unordered lists unless you're presenting truly discrete items where a list format is the best option, or the user explicitly requests a list.

Instead of listing items with bullets, incorporate them naturally into sentences. Your goal is readable, flowing text that guides the reader naturally through ideas.
```